Rich text descriptions, icons, dates, identifiers, charts and drag-and-drop each get a designated library in the sample project management app specified for Anthropic's archived re:Invent 2025 coding agent demo. Descriptions use React Markdown, icons use Lucide React, dates use date-fns v4, and unique IDs use uuid v11. Burndown, velocity and pie charts are built with Recharts v3.5. Dragging and dropping on Kanban boards relies on `@dnd-kit/core` v6.3.1 and `@dnd-kit/sortable`. The list belongs to `prompts/canopy/BUILD_PLAN.md`, the specification for Canopy.